An email tool could receive a message body that ends halfway through a sentence, even though the call passed its schema. With strict tools (`strict: true`) on the Claude API, a truncated call can survive in the response if it still matches, and this can happen at the context window limit, at a refusal or at a stop sequence. To avoid acting on a partial value, check `stop_reason` and execute only when it is `tool_use`.